A desktop assistant maintained by Tunde Bakare connects to remote Model Context Protocol (MCP) servers. His client code opens a GET request to keep a stream running and tracks a protocol session with each server. A partner announces that its server now follows MCP revision 2026-07-28, and Tunde asks whether his code still fits.

Both habits depend on features that this revision dropped. Revision 2026-07-28 changed the behavior of the Streamable HTTP transport, and its changes included removal of the GET stream endpoint and removal of protocol-level sessions. In this revision, every client message is its own HTTP POST, and long-lived change notifications arrive on the response stream of a `subscriptions/listen` request.

The burden of adapting falls on Tunde's client: MCP clients must ensure they handle backwards compatibility correctly.